**Q: Before I put NVIDIA OpenShell under our Claude agents, I want to confirm something. It's open source rather than a proprietary NVIDIA product, correct?**

Correct. NVIDIA OpenShell is open source, and its license is Apache 2.0. Anthropic stated this in its Claude changelog entry of Sep 28, 2026, which announced that OpenShell can act as the runtime for self-hosted sandboxes in Claude Managed Agents. That integration was labeled a public beta at the time. Within it, OpenShell is the component that controls what an agent can access and do.